Prompt caching, the Claude API feature that reuses a recently processed prompt prefix, is especially useful in four situations: prompts that include many examples, prompts with large amounts of context or background information, repetitive tasks that keep the same instructions, and long multi-turn conversations. In each case a consistent prefix can be read from the cache.